An administrator who wants to limit which models a group of Claude Code developers can pick has a way to do so in Claude apps gateway. Developers behind a gateway still choose the answering model separately from it, using model environment variables or the `/model` command. The setting that bounds their choice is the per-group allowlist named `availableModels`.